Richer context is the stated reason for an in-house legal team to link its document management, chat and project tracking tools to Claude's plugin for legal work. MCP, the Model Context Protocol, is the route by which those three kinds of tool are connected. The plugin that takes these connections is Legal, listed in the Claude marketplace.